Yuki is a student on a tight usage allowance. She keeps adding "don't launch a big multi-agent run" to her Claude Code prompts and would prefer a real off switch for herself.

What she wants to disable is dynamic workflows, scripts that orchestrate many subagents. Claude Code gives an individual user three options. She can toggle Dynamic workflows off in `/config`, which persists across sessions. She can add a key to `~/.claude/settings.json`, which also persists across sessions:

```json
{
  "disableWorkflows": true
}
```

Or she can set the environment variable `CLAUDE_CODE_DISABLE_WORKFLOWS=1`. Claude Code reads that variable at startup, so it applies wherever she sets it and must be in place before she launches. Turning workflows off also makes ultracode unavailable, and a run already in progress keeps going.